# Households in Systems That Store Only Accounts

Claude for Financial Advisors is a plugin from Anthropic that gives advisors ready-to-run workflows for Claude Cowork, drawing live data from their firm's tools through third-party connectors. One of its rule files, `partials/rules/account-only-systems.md`, deals with a particular kind of system: one whose records are accounts and the people or entities that own them. A custodian is one such system. It has no household object to look up, so a household cannot simply be fetched from it.

The rule file closes this gap with a step that comes before the system's read, the request that pulls the account data. It tells Claude to find the household's accounts itself before that read goes out. Claude is to search the system's client and account-owner records by the names of the household's members, and then ask the advisor which accounts belong to the household.

The question goes to the advisor because names are not enough to settle it. A joint account, a trust account or an account held under a maiden name can each belong to the household without a name match. In the rule file's words, "A read can't do this for you. Which accounts make up a household is the advisor's to say."

The rules also place this question among those a skill asks. It is the household question that the skill already asks, applied to a system that knows only accounts. When some other question is open, Claude is told to ask about the accounts in the same message.